The CRED team, in Anthropic's customer story about the Indian fintech platform, explained its approach to AI as a rethinking of the company's core workflows. The stated aim was "to create a flywheel of faster research and decision-making cycles, driving higher-quality execution." CRED pursued this approach by using Claude across its software development lifecycle.